Within one `assistant` message, the `fallback` block of Resumable Messages (Claude API beta, header `resumption-2026-10-08`) decides how unanswered tool calls are treated. The block marks where another model took over a turn that Claude refused. Any tool call that sits ahead of it in that same message and has no result is skipped by the API. The application must not execute such a call. The call still goes back in `messages`, because complete blocks are returned as received.